Only texts that a user sends to themselves (self-chat) reach the assistant when the iMessage plugin for Claude Code has no configuration on disk. A missing config counts as the `allowlist` policy with empty lists, so every other sender is dropped. The plugin, part of the anthropics/claude-plugins-official repository, looks for that access configuration at this path:

```
~/.claude/channels/imessage/access.json
```